Gareth's Claude for Government organization was deactivated during a reorganization, and Anthropic later reactivated it. He restarted the nightly script that collects usage reports, changed nothing in it, and now every request comes back with a 401 error.

The cause is the deactivation itself. Deactivating an organization revokes every one of its admin API keys, the read-only credentials that scripts use to reach audit events and usage reports. A revoked key returns a 401, and reactivation doesn't bring it back.

The fix is new keys. An Owner or Primary Owner opens **Settings > Admin API keys** in the organization admin portal, selects **Usage and cost reports** under **This key can read** (the **Analytics API** setting must be on), enters a name, and clicks **Create key**. The full key is shown once, so it should be copied and stored right away. Each other tool needs a replacement too.